The region where an Anthropic Workspace's data is stored is fixed at creation. Terraform cannot alter it afterward, and any plan that attempts a change fails. The one listed option is "us", and leaving the setting out yields 'us' as well. The String argument that holds this region is `workspace_geo`, found under `data_residency` in the `anthropic_beta_workspace` resource of the `anthropics/anthropic` provider.